Switching between a Mac at home and a Windows PC at the studio, an architect has already enabled voice typing with Claude on both. He keeps forgetting which key starts it on which machine, and he is unsure whether he must speak in some formal way.

Quick write, the beta dictation feature in Claude Desktop announced on December 17, 2026, uses a held key that depends on the operating system. On macOS, the user holds Right Command. On Windows and Linux, the user holds Right Ctrl. So the architect holds Right Command at home and Right Ctrl at the studio. While holding the key, he says what he wants to write, the way he would normally talk. The resulting text is typed where his cursor is.